Priya runs internal tooling at a logistics company, and her leadership wants to know which of the skills that staff use with Claude are actually getting picked up. Until now she has been asking team leads to guess and collecting the answers in a spreadsheet.

The Claude API has an endpoint for this question, called Get Skill Usage. It returns usage metrics for each skill in the organization for a given day, sorted by skill name. Priya calls it with a GET request to:

```
https://api.anthropic.com/v1/organizations/analytics/skills
```

Two conditions apply before the call works for her. Her organization has to be on a Claude Enterprise plan, and the API key she sends has to carry the `read:analytics` scope. A key without that scope does not meet the endpoint's requirement.